A developer building a Model Context Protocol (MCP) server may want to guide how a language model interaction goes, give the model extra data, or let the model perform an action. The 2026-07-28 MCP specification has a server primitive, meaning a fundamental building block, for each of those three needs. Guidance comes from Prompts, additional context comes from Resources, and actions or information retrieval come from Tools.